Owen asks Claude about a tent at an outdoor store and gets an answer right away. When he asks where his order is, a Connect button appears in the chat.

The store's MCP server uses lazy authentication, an OAuth-only setup that asks for sign-in only when a tool needs it. In the Claude app, its setting is **Sign in when needed**. Product search needed no account, but the order question went differently:

1. Claude called the tool that lists orders, which needs sign-in.
2. The request had no access token, the temporary secret that identifies one person, so the MCP server refused it with a `401` error.
3. The Claude app showed the Connect button.

After Owen clicks Connect and signs in to the store, Claude calls the tool again, this time with an access token.